An `advisor_20260301` entry in a Messages API request's `tools` turns on the beta advisor tool. The request's top-level `model` is the executor, which does the task, and the `model` inside the entry is the advisor that it consults. This fragment shows only those two fields of the entry:

```json
{"type": "advisor_20260301", "model": "claude-opus-5-5"}
```

The tool also takes `max_uses`, `max_tokens` and caching options. The request needs the beta header `advisor-tool-2026-03-01`.